**Q: The install check in the Claude Cookbook Skills notebook says my anthropic package is too old. I upgraded it, but the notebook still seems to use the old one. What am I missing?**

Most likely the kernel restart. The Claude Cookbook tutorial "Introduction to Claude Skills" (published October 14, 2025) needs version 0.71.0 or later of the `anthropic` Python SDK. Fixing an old version takes two steps. First, install a recent enough release:

```bash
pip install anthropic>=0.71.0
```

Second, restart the Jupyter kernel, the process that runs the notebook's code, so that it picks up the new version. Clear any ❌ or ⚠️ warnings from the installation check before continuing with the notebook.